An insurer with a large body of reference material might try to include all of it in every request that its Claude chatbot sends. At that scale the bill can climb, replies can slow down, and the prompt can run into the limit of the context window. Retrieving only the relevant material per question avoids sending the full load. For support systems whose context needs are extensive, the demonstrated results are better accuracy, faster answers and reduced API spending. The technique is named Retrieval Augmented Generation (RAG).